**A customer is leaving our EFS tier. What does offboarding involve on the Claude side?**

Ending Enterprise Frontier Safeguards (EFS, in beta for customer traffic) for a customer covers three actions: moving the customer's traffic, removing the mark, or deleting the user profile. Each relates to how EFS is set up. Traffic matters because EFS applies to every request in a workspace that has it on, and customers without EFS go through a separate workspace with it off. The mark is the eligibility marking you placed on the customer's user profile during onboarding. The user profile is the API record that lets Anthropic tell that customer's requests apart from yours and your other customers'. The steps are under "End EFS for a customer".